**Prompt review: a tweet sentiment classifier for Claude**

The draft under review:

```
Categorize whether the tweet is positive or negative.
I loved this movie!
Positive
```

**Comment 1: the example has no structure or label.** The sample tweet and its answer run straight on from the instruction. When adding examples to a Claude prompt, be explicit about what you are showing and mark it with XML tags, such as `<sample_input>` and `<ideal_output>`.

**Comment 2: the selection is too easy.** A plainly happy tweet is a reasonable representative example, and the set should cover the most important use cases. It should also include corner cases that might trip up the model. Sarcasm is one for this task: "Yeah, sure, that was the best movie I've seen since 'Plan 9 from Outer Space'" reads as positive on the surface and is actually negative.

**Comment 3: flag the hazard and justify the answer.** State what Claude should watch for, then follow that context with an example. Where the reason for a label is not obvious, explain it.

The revised prompt:

```
Categorize whether the tweet is positive or negative.

Here is a example input with an ideal response
<sample_input>
I loved this movie!
</sample_input>
<ideal_output>
Positive
</ideal_output>

Be especially careful with tweets that contain sarcasm.
For example:
<sample_input>
Oh yeah, I really needed a flight delay tonight! Excellent!
</sample_input>
<ideal_output>
Negative
</ideal_output>

The enthusiasm here is sarcastic, so the sentiment is negative.
```

This version shows Claude exactly how to respond to an ordinary tweet and to a sarcastic one.